**Q: Just confirming the order in Harness Loop: review happens after the code is written but ahead of verification?**

Correct. The harness-review skill is stage 4 of Harness Loop by Thinh Le, and it is used after implementation and before verification. It sits between harness-write (stage 3) and harness-verify (stage 5), although harness-verify is also used per slice as slices land.

During review, the skill reads the change set for four things: correctness, contract fidelity, duplication and convention drift. It then reports its findings and triages them. The reviewer agent is the role that owns this stage in the plugin's five-stage process for AI coding agents.